`group_type` is an optional query parameter on both list endpoints of Claude Platform's Rate Limits API, the organization one and the workspace one. It restricts the response to a single category of rate limit group. The valid values are `model_group`, `batch`, `token_count`, `files`, `skills`, and `web_search`. In this Python SDK example, the iterator fetches more pages automatically:

```python
client = anthropic.Anthropic()

rate_limits = client.organization.rate_limits.list(group_type="batch")

# Automatically fetches more pages as needed.
for entry in rate_limits:
    models = f" ({', '.join(entry.models)})" if entry.models else ""
    print(f"{entry.group.type}{models}")
    for limit in entry.limits:
        print(f"  {limit.type}: {limit.value}")
```